**How the inbox-manager skill handles an unhappy customer**

The inbox-manager skill in Anthropic's Small Business plugin limits what Claude drafts for an unhappy customer. Claude is to write the acknowledgement only, with no fix and no offer, and get it to the owner fast, because compensation and blame are owner decisions. The skill's example:

```
Hi Marisol,
Sorry — that shouldn't still be cycling after we were out. I'm looking at it
now and I'll call you today.
Thanks, Ray
```

Claude then flags the email in "needs you," which marks it for the owner's attention, so that the owner, Ray in this example, actually calls.